An application that pairs a Claude Mythos 5 executor with an advisor, through the beta advisor tool, has two model names to edit when it upgrades. The advisor's `model` must become either `claude-fable-5-2` or `claude-mythos-5-2`, the two advisors a Claude Mythos 5.2 executor takes. The executor itself changes from `"claude-mythos-5"`, as in this Python line:

```python
model = "claude-mythos-5-2"
```

Confirm that the organization has access to Claude Mythos 5.2 before switching IDs.